A shutdown signal can reach a self-hosted Claude Managed Agents (beta) worker in the middle of a work item. The Python `EnvironmentWorker` then needs the chance to stop that item and upload the memory files that changed. It gets that chance when its task is canceled rather than its process killed. The event loop's `add_signal_handler` connects both SIGINT and SIGTERM to `task.cancel`, and `contextlib.suppress` absorbs the resulting `asyncio.CancelledError`.

```python
task = asyncio.create_task(worker.run())
loop = asyncio.get_running_loop()
loop.add_signal_handler(signal.SIGINT, task.cancel)
loop.add_signal_handler(signal.SIGTERM, task.cancel)
with contextlib.suppress(asyncio.CancelledError):
    await task
```